The max output figure for Claude Fable 5.2, 128K tokens, is the limit on the synchronous Messages API. A beta header, `output-300k-2026-03-24`, allows up to 300k output tokens on the Message Batches API, but only for listed models: Claude Opus 5.5, Opus 5, Opus 4.8, Opus 4.7, Opus 4.6, Sonnet 5.5, Sonnet 5, Sonnet 4.6, and Haiku 5.5. That list does not include Claude Fable 5.2, Claude Opus 5.6, or Claude Sonnet 5.6.